**I'm building a test that inspects our SPIFFE tokens before we turn on Claude API federation. Which fields should it check, and where does each one come from?**

Check four claims on the JWT-SVID, the signed JWT that carries a SPIFFE identity:

- `sub` is the workload's SPIFFE ID, as the JWT-SVID spec defines it.
- `aud` is supplied by the caller when it fetches the token through the SPIFFE Workload API. For Anthropic it is `https://api.anthropic.com`.
- `iss` is required by Anthropic.
- `iat` is also required by Anthropic.

The last two deserve the most attention. The JWT-SVID spec mandates neither `iss` nor `iat`, yet Anthropic's Workload Identity Federation requires both, so your SPIFFE implementation has to be configured to populate them.